**The `aud` claim of a workload authorization grant**

`aud` is an array with a single item: your authorization server's issuer URL, written exactly as it appears in your metadata. It is a claim of the Claude Managed Agents workload authorization grant, a short-lived JWT that Anthropic sends to your token endpoint to identify an agent and its organization.

```json
{
  "aud": ["https://auth.example.com"]
}
```

Your metadata determines the value. Workload authorization grants are in beta and available by request.